Who reads a fetched web page in Claude Code depends on the session. In one path, Claude makes the WebFetch call directly and Claude Code's background-task model does the reading. The other path hands the page to a built-in subagent, and it needs both a claude.ai account sign-in and Claude Code v2.1.287 or later, though certain setups turn it off even then. That subagent is called `web-fetch`.